Sofia leads customer support at a booking company. When a customer finds a bug, she posts it in the team's Slack channel, where it waits until a developer notices, reads it, and starts on a fix. Small bugs sometimes scroll out of sight for a week.

Claude Tag is the best option for routing bug reports from Slack to pull requests with Claude Code. It is available on Team and Enterprise plans, so Sofia's company needs one of those. The way it works is simple: she mentions `@Claude` in Slack along with the bug report and gets a pull request back. A pull request is a proposed code change that developers can review before merging it. With Claude Tag, the task is routed straight from team chat, and the developers receive a proposed fix to look at instead of a message to act on.